# Change Review: "Add Tracing to All Claude Traffic"

**Proposed change:** Install the Anthropic SDK and register an OpenTelemetry tracer provider in the `orders` service, then mark tracing complete for both services. The `orders` service calls the Claude API with the Anthropic SDK. The `search` service calls it with the OpenAI SDK.

**Comment 1: The steps for `orders` are right.** Installing the Anthropic SDK and registering a tracer provider is how SDK tracing is set up. It happens in code and needs no special permission, so this part can merge today.

**Comment 2: `search` is not covered.** SDK tracing reaches only clients that use the Anthropic SDK. Traffic from the OpenAI SDK needs API tracing, which covers any client. To enable it, someone adds a destination in the Claude Console or through the Admin API, and that person needs the Admin permission.

**Comment 3: Keep SDK tracing even after API tracing is on.** The two overlap on Messages API requests, Message Batches API requests, Sessions API requests, and token usage. They differ elsewhere. The `orders` service uploads files through the SDK and runs client tools with the tool runner, and API tracing alone records neither. Tools in a self-hosted sandbox are also captured by SDK tracing and missed by API tracing alone, which matters if we add one later.

**Comment 4: Update the scope.** Running the two together takes both setups: the SDK work in code plus the destination in the Console or Admin API. The combination requires the Admin permission and covers any client, the OpenAI SDK included.

**Verdict:** Approve the code change, and open a follow-up ticket for an admin to add the destination.